A freelance DevOps consultant is building a small check for a client's pipeline. It should confirm that a workspace identifier read from Terraform has the expected format, and she needs to know what that format is. The value comes from the reply-mode sources of `anthropic_beta_claude_tag_slack_workspace`, the resource for a connected Slack workspace in the Anthropic Terraform provider, which is public beta software.

The attribute is `slack_workspace_id`, found in `sources.reply_mode.slack_workspace`. It is a read-only String that holds the workspace's identifier, and that identifier starts with `slws_`. Her check should therefore test for the `slws_` prefix. A test for a leading `T` would be wrong here: values such as `T0123ABCD` are Slack's own workspace identifiers, which appear as `workspace_id` under `sources.reply_mode.slack_grid_channel.slack`. Because `slack_workspace_id` is read-only, her check only reads it.